**Part of our customer-facing product runs on Claude Haiku 4.5 on Google Cloud. Do we have to upgrade the model before Enterprise Frontier Safeguards can cover it?**

That depends on which Google Cloud offering you use. Claude Models on Google Cloud (Anthropic managed) supports two Haiku models for Enterprise Frontier Safeguards (EFS) on customer traffic, Haiku 5.5 and Haiku 4.5, so there you can stay on 4.5. The Claude API supports the same pair. Both provide it in beta on the Messages API.

On the Google managed offering, upgrading to Haiku 5.5 wouldn't help, because no Haiku model is listed. Amazon Bedrock (bedrock-runtime) lists none either. EFS stores eligible customers' safety data in a bucket that you or they hold.